Mónica Kang is building a settings screen for a tutoring product, with one dropdown for effort level and another for thinking type. She has hard-coded the options, and she worries about offering a choice that the selected Claude model does not accept.

She can fill both dropdowns from the Claude API's beta Get a Model endpoint, `GET /v1/models/{model_id}`. In its example response, `capabilities.effort` carries its own `supported` flag, plus a separate `supported` flag for each level: `low`, `medium`, `high`, `xhigh` and `max`. Under `capabilities.thinking.types` there are `supported` flags for `adaptive`, `between_tools`, `disabled` and `enabled`.

```json
"effort": {
  "supported": true,
  "xhigh": {
    "supported": true
  }
}
```

That excerpt shows one level. Mónica hides the effort dropdown when the top-level flag is false, and otherwise lists the entries whose own flag is true.